The **Add compute** command is what you run on a server, lab machine, or cluster to connect it to Claude Science (beta) as your own compute. Run it on the machine again if the machine isn't in the list or stops responding. Also check that you signed in on that machine with the same Claude account and the same organization.